# Memory Stores and Archiving in the Claude API

A memory store, written `memory_store` in the Claude API, is a named container that holds an agent's memories. Each store is scoped to a workspace. An agent reaches a store through a session: the store is attached via the session's `resources[]`, and the attachment mounts it as a directory. The agent can both read from that directory and write to it.

Every store has an ID of the form `memstore_...`. The beta endpoint for archiving a store uses that ID as its only path parameter, a string named `memory_store_id`:

```
POST /v1/memory_stores/{memory_store_id}/archive
```

Two rules govern this operation.

**Archiving is permanent.** Once a memory store has been archived, the action can't be undone. Because the path parameter determines which store is affected, the `memstore_...` value deserves a check before the request is sent.

**Archiving twice changes nothing.** When the request names a store that is already archived, the API returns that store unchanged.

The two rules cover different situations. Consider a team with two stores, one for a finished project and one for a project still under way. If a developer archives the finished project's store and a colleague later sends the same request, the second call simply returns the archived store as it was. If the developer pastes the ID of the active project's store by mistake, that store is archived and the step can't be reversed. Repeating the call on the same ID leaves the store as it is, while a call with the wrong ID has a lasting effect.